Asking Claude to "reply with JSON and nothing else" works against attribution: on supported models like claude-opus-5, a JSON-only prompt might yield a response with few or no citations to the documents provided. An ordinary question, with no special citation wording, gets citations on the text blocks that draw on those documents. The mechanism in the Claude Messages API is the `search_result` block with `"citations": {"enabled": true}`.